An architect's firm wants partners to show floor plans from their desktops during web calls. The engineer adding this feature cannot tell which kind of page element should receive the shared screen.

The Zoom Video SDK for Web answers that question itself. As the Zoom plugin's video-sdk/web skill in Anthropic's knowledge-work-plugins repository shows, the app calls `stream.isStartShareScreenWithVideoElement()` before starting a screen share. If it returns true, the app passes a video element to `stream.startShareScreen()`, cast as `video as unknown as HTMLCanvasElement`. Otherwise it passes a canvas element.

```javascript
const stream = client.getMediaStream();

if (stream.isStartShareScreenWithVideoElement()) {
  const video = document.getElementById('share-video');
  await stream.startShareScreen(video as unknown as HTMLCanvasElement);
} else {
  const canvas = document.getElementById('share-canvas');
  await stream.startShareScreen(canvas);
}
```